**What else can I do with a `file_id` besides download it?**

*I'm adding an admin screen for documents our Agent Skills generate. I'd like to show details, list everything and offer a remove button.*

The Files API in the Anthropic Python SDK has a call for each of those. `retrieve_metadata` returns fields such as `filename` and `size_bytes`. Iterating over `list()` yields all files, each with `filename` and `created_at`. `delete` removes one file by ID.

```python
info = client.files.retrieve_metadata(file_id=file_id)
print(info.filename, info.size_bytes)

for file in client.files.list():
    print(file.filename, file.created_at)

client.files.delete(file_id=file_id)
```

For Skill output, the `file_id` comes from the code-execution tool result blocks in the Claude Messages API response that created the document.